On macOS and Linux, the Claude Code installer leaves PATH unchanged in two shell-related cases. The first is a shell other than Zsh, Bash or fish. The second is a symlinked startup file, meaning that the file your shell reads at launch, such as `~/.zshrc`, is a symbolic link. With either setup, if a new terminal can't find `claude`, add the install directory `~/.local/bin` to PATH yourself. Other setups, such as WSL or CI, also skip the update.